Linking a repository's GitHub OIDC tokens to an identity in an Anthropic workspace takes a rule that matches the repository's claims, such as a subject beginning with `repo:your-org/your-repo:`, and points at a service account. That account (ID `svac_...`) is created first at Settings → Service accounts in the Claude Console and added to the workspace where it will act. The rule then receives an `fdrl_...` ID. These are the second and third steps, following issuer registration, of Workload Identity Federation setup for Claude Code Action.